Commit Commands, the git plugin listed in the Claude marketplace on claude.com, writes pull request descriptions as one of its key features. The listing describes these as comprehensive, and says they contain summaries along with test plan checklists. Pull requests are created through the plugin's `/commit-push-pr` command.